A license that cannot be confidently classified should be marked "needs review," and it should not be labeled permissive. Permissive is only one of the six classes used for sorting packages, alongside weak copyleft, strong copyleft, public domain, non-OSI and unknown, and an uncertain package does not fall into it by default. Claude receives this instruction from the oss-review skill, run as `/ip-legal:oss-review`, which belongs to the ip-legal plugin in Anthropic's claude-for-legal repository on GitHub.